**`connectToRTMS` and the webhook handler**

`connectToRTMS` is the function in the Zoom plugin's example (Anthropic's knowledge-work-plugins repository) that opens a Zoom RTMS (Realtime Media Streams) connection with the `ws` library. An `app.post('/webhook')` handler calls it on `meeting.rtms_started`, passing `server_urls[0]`, `stream_id` and `signature` from the payload, then responds with status 200. When the socket fires `open`, the function authenticates with a JSON message.

```javascript
const WebSocket = require('ws');

app.post('/webhook', (req, res) => {
  const { event, payload } = req.body;
  
  if (event === 'meeting.rtms_started') {
    const { server_urls, stream_id, signature } = payload;
    connectToRTMS(server_urls[0], stream_id, signature);
  }
  
  res.status(200).send();
});

function connectToRTMS(url, streamId, signature) {
  const ws = new WebSocket(url);
  
  ws.on('open', () => {
    ws.send(JSON.stringify({
      type: 'auth',
      stream_id: streamId,
      signature: signature
    }));
  });
}
```